**Q: `/design-sync` left a `.design-sync/artifact.json` in my repo. Generated junk, so gitignore it?**

Commit it. When Claude Code's `/design-sync` publishes your React components to claude.ai as a Design System artifact, Claude records that artifact's link in `.design-sync/artifact.json`. Having the file in version control is what makes later syncs, whether yours or a teammate's, update the same artifact.

The file isn't sufficient for teammates, though. On Team and Enterprise plans, make each teammate who will sync an editor of the artifact. Their `/design-sync` runs need editor access in order to publish to it.